To know what a user recently ran in the terminal, what those commands printed, and which tabs are open, Claude can rely on tools added for VS Code in Claude Code 2.1.345. A user who wants to be asked first, or who wants one of these tools switched off, can arrange either through permission rules, which apply to each tool separately.